The outcomes feature was withdrawn from self-hosted Claude Managed Agents in releases after 0.16.0. Sending a `user.define_outcome` event to such a release produces a `400` error, so clients put the task in a `user.message` event instead. Timing matters as well. Any outcome that remains open when the upgrade happens gets no verdict, so an operator on 0.16.0 or earlier lets open outcomes finish before switching releases.